**Testing an MCP form or link request in Claude**

To see a remote Model Context Protocol (MCP) server's form or link on screen, a developer can use the Claude Code extension for VS Code (2.1.346 or later). A server added directly to Claude Code also shows them in interactive terminal sessions and the desktop app's local Code tab sessions. Connector-added servers in those local sessions, and chats on claude.ai, desktop or mobile, depend on the call declaring the `elicitation` capability. The mobile app needs updating first, as older versions can miss requests. These forms and links are MCP elicitation on specification version 2026-07-28.